`http_client=DefaultAioHttpClient()` is the argument that moves `AsyncAnthropic`, the Anthropic Python SDK's async Claude API client, from the default httpx2 backend onto aiohttp. Both classes are imported from `anthropic`, and the `anthropic[aiohttp]` extra has to be installed. The switch is intended for high-concurrency async workloads.

```python
from anthropic import AsyncAnthropic, DefaultAioHttpClient

async with AsyncAnthropic(http_client=DefaultAioHttpClient()) as client:
    ...
```